`metrics`, `variants` and `examples` alone make a renderable hillclimb `state.json` for an eval report on Claude Platform. The renderer, which turns that file into `report.html`, shows whatever is present and hides whatever is absent, so leaving out optional data does not break the report. A richer state that adds reps, splits, judge explanations, attachments or CIs (confidence intervals) gets each of those rendered as well.